**Q: How big is Spellbook?**

A: At the time of Anthropic's customer case study, the legal AI company Spellbook had grown to 5,000 customers and 250 employees. The case study says growth accelerated after Spellbook launched its Claude-powered features. Spellbook launched in 2022, and its 5,000 customers were spread across 80 countries. They ranged from law firms to in-house legal teams at companies such as LG, Dropbox, and eBay. On usage, the case study reports about 530,000 contract reviews a month run by Spellbook's Claude-powered review agents, along with more than 700,000 monthly chat messages from practicing lawyers.